**Dropping the hand-built loop while keeping your own process**

A game studio's build engineer wrote a helper that asks Claude to investigate failed nightly builds. Most of his maintenance time goes to the plumbing that passes tool requests and results back and forth. He wants to delete that code, yet he likes running the helper on the studio's build machine.

The Claude Agent SDK occupies this middle ground. It provides the agent loop, which is the repeated cycle of model calls and tool use, along with tool execution. Both happen in a process that the developer operates.

On one side is the Messages API, where he would keep writing the loop and running tools himself. On the other is Claude Managed Agents, where Anthropic would host the runtime too. The SDK's overview is at https://code.claude.com/docs/en/agent-sdk/overview.